**Side by side: steering reasoning depth on Claude Opus 4.5 and Claude Sonnet 5.5**

Both models accept the Claude API's effort parameter, sent as `output_config.effort` in the Messages API, yet it relates to thinking differently on each.

| | Claude Opus 4.5 | Claude Sonnet 5.5 |
| --- | --- | --- |
| Thinking mode | Extended thinking only | Adaptive thinking by default |
| Controls for a reasoning task | Effort plus `budget_tokens` | Effort |
| How depth is set | The developer sizes the thinking token budget | Claude decides, steered by effort |

On Claude Opus 4.5 (`claude-opus-4-5-20251101`), tuning takes two steps in a fixed order. Pick the effort level that suits the task, and afterwards set `budget_tokens`, the thinking token budget, according to how much reasoning depth the task requires. Opus 4.5 is the one extended-thinking-only model on which effort is supported.

On Claude Sonnet 5.5 in adaptive mode, Claude determines when and how much to think, and effort shifts that judgment. Raising the level produces thinking that comes more readily and runs longer. Lowering it allows simple problems to be answered with no thinking at all.

One property is common to the two: effort does not depend on thinking being active. It acts on every output token, including text and tool calls, so a response with no thinking is still shaped by the level.

Lifecycle matters when choosing between them. Claude Opus 4.5 is deprecated on Anthropic-operated platforms, and the Model deprecations page gives its retirement date and recommended replacement. Partner-operated platforms retire models on schedules of their own.